Order matters when renaming `cli` to `code` in a Claude apps gateway policy that serves Claude Desktop. One condition for the Code tab to use `code` settings is that the Claude Code managed settings on the session's machine (the remote host over SSH) name the gateway. Renaming too early can leave the Code tab either not starting or starting without those settings. First roll out the client-side managed settings to those machines, and change the key afterward.